**Claude Tag: pulling deal and account state into Slack**

Claude Tag can pull account and deal state from a connected CRM into the Slack channel where a sales or customer-success team discusses it. The team gets three kinds of output: answers about an account delivered in the thread, pre-call briefs, and a scheduled weekly pipeline digest. A deal here is a sales prospect tracked in a CRM such as Salesforce or HubSpot, and an account is a customer record. The channel needs a Go-to-market connection for Claude to reach those records.